**Finding out why a Claude Code hook approved or blocked something**

When the question is why an action was allowed or stopped by a hook (an event-triggered shell command in Claude Code), the session record will not answer it. Anthropic's article "Claude Code power user customization: How to configure hooks" puts it this way: "The transcript files will show what Claude did, but not why your hook took the action to approve or block something." The remedy it recommends is logging inside your own hook scripts, and its example of this is a small bash wrapper named log-wrapper.sh.